**`email` and `name` claims in sign-in with Claude**

`email` and `name` are conditional claims in the ID token for signing in with Claude, a beta service on Claude Platform. `email` holds the address on the person's Claude account and is present only when the authorization request includes the `email` scope. `name` holds the full name on the account. It is present only when the request includes the `profile` scope and the account has a name. Both scopes need `openid`.